An insurance claims app decides that a bulk review has finished when nothing arrives for five minutes. The timer misfires on slow days and says nothing about how the review ended.

Claude Managed Agents (beta) sends an explicit signal. A workflow run, the execution of a program the agent wrote to run many agents, closes with `workflow_run.status_ended`. It is always the last of that run's `workflow_run.*` events, and its `result` reports the ending:

```json
{
  "type": "workflow_run.status_ended",
  "id": "sevt_01ghi...",
  "workflow_run_id": "wrun_01J8XkN5uT3vHpLqRfWdY2",
  "result": { "type": "completed" },
  "processed_at": "2026-10-09T14:09:12Z"
}
```

The developer drops the timer, matches `workflow_run_id` to the run being tracked, and reads `result.type`. A `completed` value means the workflow finished running. It doesn't say whether the work passed.